**One request fails, another passes, and both use unsupported features**

Picture two OpenAI SDK requests sent to Claude. The first attaches audio as an `input_audio` content part, or a document as a `file` part, and comes back with a 400 error because neither audio nor file input is supported. The second sets `reasoning_effort` and marks a function `strict`. Neither setting raises an error, and neither takes effect. This split is how Anthropic's OpenAI SDK compatibility layer operates: the majority of unsupported fields are dropped silently, while these two content part types are refused.